`onCloudRecordingStatus` is the delegate callback through which the Zoom Video SDK for Linux reports cloud recording status. It receives two arguments, a `RecordingStatus` value and an `IZoomVideoSDKRecordingConsentHandler*`. A status of `Recording_Start` indicates that recording has started. The Zoom plugin's example overrides the callback in the application's delegate and prints a message in that case:

```cpp
void onCloudRecordingStatus(RecordingStatus status, 
                            IZoomVideoSDKRecordingConsentHandler* handler) override {
    if (status == Recording_Start) {
        printf("Recording started\n");
    }
}
```